Enterprise Frontier Safeguards (EFS), Anthropic's beta Zero Data Retention offering for eligible organizations using Claude's most capable models, does not let customers add their own classifiers. Traffic is checked by Anthropic's automated safety monitoring, a set of automated systems that look for patterns of misuse across many requests. Under EFS, the customer's part is to own the storage and to have its team review any findings.